**Plain-language questions about live security data in Claude**

Threat alerts, posture issues, identities, OAuth grants and discovered agents held in a Reco tenant can all be asked about in ordinary language from within Claude. A user might ask Claude about current threat alerts or about the agents that have been discovered, and the query runs against live data. The piece that makes this possible is Reco's MCP (Model Context Protocol) server, listed in the Claude marketplace as the Reco connector.